# Briefing: Cleanup, Resume and Upgrades for Zoom Contact Center on iOS

**The document.** The guidance below comes from the "Contact Center iOS 5-Minute Preflight Runbook", found at `skills/contact-center/ios/RUNBOOK.md` in the partner-built Zoom plugin within Anthropic's GitHub repository anthropics/knowledge-work-plugins. It is a checklist intended for use before deep debugging begins. Its status is that of a recommended operational convention. It is not a required skill file, and `SKILL.md` remains the skill's entrypoint.

**Ending a session.** The runbook asks for a clean finish: end the channel session and release the service resources. For iOS integrations it adds that app lifecycle callbacks should be forwarded.

**When rejoin or resume fails.** Lifecycle callbacks appear again in the runbook's decision tree. A failed rejoin or resume is traced there either to lifecycle callbacks or to a mismatch in the deep-link/scheme configuration. A team that sees this symptom can review its callback forwarding and its deep-link settings together.

**Before a release.** According to the runbook, the names used by Zoom's SDK and APIs can drift by version. Current names should be validated against the docs or raw docs before shipping. The runbook lists these places to check:

- https://developers.zoom.us/docs/contact-center/ios/
- https://marketplacefront.zoom.us/sdk/contact/ios/index.html
- `raw-docs/developers.zoom.us/docs/contact-center/ios/`
- `raw-docs/marketplacefront.zoom.us/sdk/contact/ios/`

**Before an upgrade.** The release notes deserve a fresh reading each time, with attention to methods that have been renamed or deprecated.